**Besides the Workflow tool itself, which tools show up in Anthropic's orchestration mode example?** *Taking inventory before I port it.*

Two more appear in this Claude API example, where Workflow is the tool that fans work out to parallel subagents. The first is `report_findings`, given to the subagents so that their results come back as structured JSON instead of prose. The second is bash, specifically the Anthropic-defined `bash_20250124` tool. "Anthropic-defined" refers to the tool's definition and not to where it executes: the example runs bash locally. Your port therefore needs its own way to run the commands, and the Python version sets `BASH_TIMEOUT_SECONDS = 60` among its constants.